Lockout recovery for the IP allowlist (beta) of a Claude Platform or Claude Enterprise organization has four steps, in order:

1. Reconnect from a listed office network or VPN and click **Try again**, or reload if the button is absent.
2. Have an admin or owner on a listed network add your address.
3. Fix the list yourself, if you're an admin or owner and the checkbox allowing settings access from any IP address is selected.
4. Ask Anthropic support (support.claude.com) to turn off the allowlist when no admin or owner can reach the page.

In Claude Enterprise, "admin or owner" means owner or primary owner.